An IT operations engineer turned off a server-restart tool for her monitoring agent. Reading the agent's configuration back, she sees her setting right there, but the agent can still call the tool.

Her agent runs on Claude Managed Agents on Amazon Bedrock (beta) and gets the tool through an AgentCore Gateway, which supplies MCP tools and sets their names. A `configs` entry in an MCP toolset applies only if it uses the tool's exact name from the gateway's tool list. With any other name, the tool follows the toolset's `default_config`, and the entry still shows when the agent is read back. Seeing the entry does not confirm that it took effect.

She compares the entry with the gateway's tool list and copies the name from there. Gateway names take the form `<target>___<tool>`, so the target prefix and three underscores are part of the name.